**Q: I ran `claude mcp add` and got `MCP server "example" may not have been saved`. May not? Did it save or didn't it?**

Claude Code can't tell you, because it couldn't check. After `claude mcp add` or `claude mcp add-json` writes a server to the `user` or `local` scope, Claude Code reads `~/.claude.json` back to confirm the change. This message means that read failed, so the server may be on disk or may be missing. The reason is in the parentheses after `to confirm the change`:

```text
MCP server "example" may not have been saved: /home/user/.claude.json could not be read to confirm the change (EACCES: permission denied, open '/home/user/.claude.json'). Run `claude mcp get example` to check, then add the server again if it is missing.
```

Here the reason is `EACCES: permission denied`.